**Choosing which tunnel's token to reveal**

To tell the Claude API which tunnel's connector token to reveal, a developer puts the tunnel's ID, a string that looks like `tnl_...`, into the URL between `/v1/tunnels/` and `/reveal_token` and sends a POST request. That slot is the `tunnel_id` path parameter, the only one that the Tunnels API's Reveal Tunnel Token endpoint takes. As a research preview, this API needs the header `anthropic-beta: mcp-tunnels-2026-06-22` and can change with no deprecation period.